**The core workflow of slack-gif-creator**

slack-gif-creator, a skill in Anthropic's anthropics/skills repository, builds a Slack GIF in three steps. First, create a `GIFBuilder`, imported from `core.gif_builder`. Second, generate frames in a loop with PIL and add each one to the builder. Third, save with optimization. The skill's example makes 12 frames at 128x128 and 10 FPS:

```python
from core.gif_builder import GIFBuilder
from PIL import Image, ImageDraw

builder = GIFBuilder(width=128, height=128, fps=10)

for i in range(12):
    frame = Image.new('RGB', (128, 128), (240, 248, 255))
    draw = ImageDraw.Draw(frame)
    # Draw your animation using PIL primitives
    builder.add_frame(frame)

builder.save('output.gif', num_colors=48, optimize_for_emoji=True)
```